**Terraform and the `ant` CLI are installed. Anything else before I define a Claude agent?** *New to this, and I'd like to avoid surprises halfway through.*

One requirement remains, and it concerns your organization instead of your machine. The Anthropic Terraform provider, currently in beta, can create Managed Agents resources only for an organization that has access to Claude Managed Agents. That condition covers `anthropic_beta_agent`, which bundles a model, a system prompt and tools, and `anthropic_beta_environment`, the isolated cloud container where those tools run.

The full checklist for an agent configuration therefore has three items: Terraform 1.11 or later, the `ant` CLI, and an organization with Claude Managed Agents access. Confirm the third one before writing the resource blocks.